# Decision guide: callouts, headings, lists and cards in `lesson.json`

The `k12-lesson-plan-creation` skill, in the anthropics/k12-teacher-skills repository, has Claude record a lesson as typed blocks in `lesson.json`. A block is picked by what its content is. These questions cover the common cases.

**Does the content need to be called out?** A `callout` block has a `kind`, and the content decides it.
- The single anchoring fact of an artifact, which is the target standard, takes `special`, typically once.
- Anything students do takes `student-task`: the anchor task, the exit ticket prompt, or a practice problem shown in the plan.
- An aside that the teacher reads silently takes `teacher-note`. Conferring moves, a watch-for and "don't resolve yet" belong here.

**Is it a title?**
- For a sub-section inside a section, choose `h2`.
- For a title over a single block, such as a table, a list group or the look-fors, choose `h3`.
- For a phase of the lesson sequence, choose `phase_header`, which renders as an h2 with minutes. Added across all phase headers, the `minutes` should equal `shared.duration`, the lesson length kept in the file's `shared` registry.

**Is it a set of items?**
- When order matters, as in the problem set or procedure steps, use a `list` with `ordered: true`. Other lists stay unordered.
- When several discrete items share one title, use a `list` with a `label`.
- When there are 2–4 parallel items of about the same length, such as exit-ticket sort buckets or tier summaries, use `cards`.
- When the items are long or uneven in length, never use `cards`; a `list` handles them.